**Troubleshooting: An IP Block Has Not Reliably Opted My Site Out of Anthropic's Crawling**

**Situation.** A site administrator blocked the IP addresses used by Anthropic's web robots (ClaudeBot, Claude-User and Claude-SearchBot) and left robots.txt, the site's file of crawler rules, unchanged. The administrator is now unsure whether the site is opted out.

**Cause.** Blocking IP addresses is not a dependable opt-out. The block impedes Anthropic's ability to read robots.txt, so it may not work correctly and may not persistently guarantee that the site stays excluded.

**Fix.** Modify robots.txt, which is the method required for opting out of crawling by Anthropic's bots, and let the bots read the file.

**If you doubt who is visiting.** Anthropic provides a list of its crawlers' IP addresses. Compare the source IP address in your logs with that list. A match indicates that the crawler is coming from Anthropic.

**If a CAPTCHA appears to have been bypassed.** Anthropic's bots respect anti-circumvention technologies, and Anthropic will not attempt to bypass CAPTCHAs on the sites it crawls. Check such traffic against the IP list before attributing it to Anthropic.

**If the behavior still looks wrong.** Site owners who believe the bots may be malfunctioning, or who have further questions, can email Anthropic. Send the message from an address that includes the affected domain, such as an `@example.com` address for a report about example.com. Without that, Anthropic has difficulty verifying the report.